The Tunnels API on Claude Platform decides what a service account may do by looking at its workspace memberships. An MCP tunnel (research preview) in a non-default workspace therefore needs two steps for a Helm install with programmatic access. Add the federation rule's service account to the workspace, then supply the workspace ID to the chart through `api.wif.workspaceId` in `values.yaml`:

```yaml
api:
  wif:
    workspaceId: "wrkspc_..."
```